Planning a team dinner, Arjun wants Claude to look up a restaurant's hours and fill in a booking form. He would like a say before Claude starts clicking on a site that it hasn't acted on before.

The built-in browser, a browser panel inside the Claude desktop app, asks for that permission. In Settings, Arjun sets the built-in browser as his preferred browser. Then he asks Claude to use a website: "Find the opening hours and phone number on this restaurant's site."

The first time Claude acts on that site, he gets three choices: allow it once, allow it always for that site, or deny it. A restaurant he will book one time suits the first choice, and a site he uses weekly suits the second.

Auto mode is the exception. In Auto mode, Claude acts on most sites without asking first.